Oleg wants his Claude Code mod to stop paying full price for a long set of labeling rules on every request. To set a cache breakpoint in `$.model.complete`, he passes `prompt` as an array of `{ text }` blocks and adds `cache: true` to the last block of static content:

```javascript
const r = await $.model.complete({
  model: 'haiku',
  prompt: [
    { text: RULES, cache: true },
    { text: e.args },
  ],
})
```

`RULES` is his own string, and the changing text follows the breakpoint. Claude Code sends the marked block with the Claude API's `cache_control` field. `system` accepts the same array form.

On a colleague's laptop the call fails with an error that ends with `takes { model, prompt } (host check)`. Arrays of blocks require Claude Code v2.1.292 or later. Earlier versions reject an array in `prompt` with that error, and they leave an array in `system` out of the request.